Field notes for a birdwatching app are ready after a bulk run, and the developer wants a plain string per species. Having worked out how to detect a successful item, they go looking for the sentences and find a list of content blocks.

In the Go SDK, text from a Message Batches API result sits behind two `AsAny()` calls. The first, `result.Result.AsAny()`, reveals the outcome; a success is an `anthropic.MessageBatchSucceededResult`, called `r` here. The second runs on each block of `r.Message.Content` and picks out the text blocks:

```go
result := stream.Current() // stream comes from ResultsStreaming
switch r := result.Result.AsAny().(type) {
case anthropic.MessageBatchSucceededResult:
    for _, block := range r.Message.Content {
        if text, ok := block.AsAny().(anthropic.TextBlock); ok {
            fmt.Printf("[%s] %s\n", result.CustomID, text.Text)
        }
    }
}
```

The `Text` field holds the response. Complete code adds cases for errored, canceled and expired results too.